**`samples/weather-stdio-server`**

`samples/weather-stdio-server` is a directory in the `modelcontextprotocol/kotlin-sdk` GitHub repository. It holds the complete code for the Kotlin weather server built in the Model Context Protocol (MCP) "Build an MCP server" tutorial. The address is https://github.com/modelcontextprotocol/kotlin-sdk/tree/main/samples/weather-stdio-server. The tutorial's Kotlin server uses MCP protocol version 2025-11-25, so clients that support only 2026-07-28 cannot connect to it.